**`/login` and feature-flag fetching as requirements for skill sync**

A `/login` sign-in with a claude.ai account and feature-flag fetching are the two things a Claude Code terminal session needs to sync claude.ai skills when the `CLAUDE_CODE_SYNC_SKILLS` environment variable isn't set. Both are required. Syncing here means downloading the skills enabled for the account, which terminal sessions support on v2.1.273 or later. There is one exception to the fetching requirement: on v2.1.341 or later, setting only `DISABLE_TELEMETRY` or `DO_NOT_TRACK` still allows the sync, unless `ANTHROPIC_BASE_URL` points at a non-Anthropic host.